Aisha's internal operations assistant has grown to cover calendars, ticketing, inventory and payroll lookups. Every request to the Claude API includes the description of every tool, though a typical question needs only one or two of them.

Tool search fits this case. It is a form of progressive disclosure, which means keeping context out of the prompt until the model needs it. Aisha marks tools with `defer_loading`, and those tools stay out of the prompt until the model's search loads the ones it needs.

The size of her tool list decides whether it is worthwhile. Tool search tends to pay off once tool definitions run past about 10,000 tokens, so she should count hers first. Deferring context can also add an extra call or more tokens downstream, so an eval of speed and accuracy should make the final decision.